An organization running Claude Desktop on 3P through a gateway needs that gateway to accept the model `claude-sonnet-5`, or whichever model the check is set to use in its place. This ID is the default model for Claude Code's built-in Auto mode safety check, which reviews actions when Claude decides what needs approval. The requirement lasts for as long as the built-in check remains in service, that is, until Anthropic ends it.